An attorney can shorten an overlong list of flagged patents in a single read-through, while a missed blocking patent can mean a launched product, a deposition a year later and treble damages on the table. That asymmetry, a "two-way door" against a "one-way door," is the reason the fto-triage skill in Anthropic's claude-for-legal ip-legal plugin favors over-flagging, with the instruction "Stay on the two-way door side. Always."